Three new hires start Monday at a payments company, and Devon, the only senior engineer who understands the login code, expects to lose weeks to explaining how it all fits together.

Anthropic's article on the key benefits of agentic coding claims that AI coding agents cut onboarding from weeks to one or two days. The mechanism it describes is that a newcomer asks the agent to explain system architecture, trace feature implementations or clarify design patterns. The agent acts as a thinking partner that is available instantly, without interrupting senior team members. For a change to the authentication system, the article says, a developer describes the requirement and the agent handles the implementation while explaining what it is doing. In the article's view, the bottleneck where only a few senior engineers understand critical systems disappears.